To stop Claude Code from backgrounding a terminal session and switching to agent view whenever `←` is pressed on an empty prompt, turn the shortcut off in the global config file. The change does not cover sessions attached to from agent view, where the same keypress continues to detach you. The entry to add to `~/.claude.json` is `{"leftArrowOpensAgents": false}`.